**Scripting screenshots and clicks from the code execution container**

*Could Claude write one Python loop that drives the browser toolset across a dozen pages? I tried adding the code execution version to its `allowed_callers`.*

That isn't supported. Programmatic tool calling on the Claude API lets code that Claude writes in the code execution container (tool version `code_execution_20260120` or later) call your tools, but a few tools are excluded. The browser use toolset, `browser_toolset_20260801`, and the computer use toolset, `computer_toolset_20260801`, accept only `"direct"` in `allowed_callers`, the field that controls who may invoke a tool. Claude can't call them from a script. Tools supplied through an MCP connector are excluded as well: they cannot be called programmatically.